**Q: We're building an MCP client that has to connect to lots of different servers. There seems to be more than one way to get an OAuth client ID. Which do we try first?**

Model Context Protocol (MCP) authorization, as of version `2026-07-28`, gives two approaches. A client that supports both should try them in this order:

1. **Pre-registration**, for when your client already has credentials for that authorization server.
2. **Client ID Metadata Documents (CIMD)**, for when client and server have no prior relationship. This is the most common case. Your client ID is an HTTPS URL where you host a JSON document about the client.

If neither is available, ask the user to enter the client ID of a client registered with the authorization server, plus its client secret if it has one. Existing clients can fall back to the deprecated Dynamic Client Registration before that prompt, if the authorization server lacks CIMD and allows runtime registration.